To stop a self-hosted Claude Managed Agents server from streaming model replies, for example because its model gateway refuses streamed calls, prepare the timeouts first. The gateway and its proxies need read timeouts raised to the value of `limits.model_call_timeout`. Next, a server on a different provider moves to the `gateway` provider, after dropping any settings that `gateway` doesn't accept. Finally, give `inference.gateway.streaming` the value `false` and apply that change.